Style guide enforcement in the brand-review skill of Anthropic's Marketing plugin covers six formatting conventions. These are heading hierarchy (when to use H1, H2 and H3), bold and italic usage, link text, image alt text requirements, code formatting for technical brands, and callout or highlight box usage. The skill assigns bold to emphasis and italic to titles or terms, and it says link text is always descriptive rather than "click here".